**Annotated catalog file: alternatives to Claude Opus 4.7**

This YAML file is an internal planning record with invented keys. Prices are base input and output dollars per million tokens. All four models offer a 1M-token context window and 128K max output.

```yaml
Claude Opus 4.7:   {price: [5, 25], effort: high, cutoff: Jan 2026}
Claude Fable 5.2:  {price: [8, 40], effort: high, cutoff: Jun 2026}
Claude Sonnet 5.6: {price: [2, 10], effort: medium, cutoff: Oct 2026}
Claude Haiku 5.5:  {price_from: [0.10, 0.50], effort: medium, cutoff: Jun 2026}
```

**price.** Nothing in the current lineup costs more than Claude Opus 4.7 except Claude Fable 5.2. Claude Haiku 5.5 and Claude Sonnet 5.6 sit at the bottom, and Haiku's figures are starting prices.

**effort.** The value is the effort parameter's default on the Claude API. Claude Fable 5.2 alone among current models shares the `high` default of Claude Opus 4.7. Adaptive thinking, in which the model chooses how much to think, is always on for Claude Fable 5.2 and Claude Sonnet 5.6; Claude Haiku 5.5 is listed simply as adaptive.

**Field to add: cache read rate.** Store it per model as a share of base input price. Claude Opus 4.7 uses 10%. Claude Fable 5.2, Claude Fable 5.1, Claude Mythos 5.2 and Claude Mythos 5.1 use 2.5%. Claude Opus 5.6, Claude Opus 5.5, Claude Sonnet 5.6 and Claude Sonnet 5.5 use 5%.

**Field to add: long batch output.** On the Message Batches API, the `output-300k-2026-03-24` beta header allows up to 300k output tokens for Claude Haiku 5.5, Claude Sonnet 4.6, 5 and 5.5, and Claude Opus 4.6, 4.7, 4.8, 5 and 5.5. Of the four entries above, only Claude Opus 4.7 and Claude Haiku 5.5 appear in that list.